**Worked example: from setup to a test run with Kane CLI Agent Tests**

A developer has added Kane CLI Agent Tests, a plugin from the Claude marketplace, and has a repository that already uses Playwright. The plugin's listing says that Claude reads the repo, proposes what to test, writes the approved tests, and triages failures without weakening the checks. Three requests show how the skill descriptions divide this work.

**First request.** The developer types "set up agent tests for this app". These words are the example given for `scaffold-agent-tests`, whose use is limited to requests to set up, scaffold, plan or write agent tests, end-to-end tests or Kane tests for the app in the repository. Reading the repo is its starting point.

**Second request.** After approving a set of acceptance criteria, the conditions that the tests are to check, the developer asks for browser tests that cover them. This fits `kane-write-e2e`, which is reserved for requests to add, write or generate end-to-end, UI or browser tests for approved acceptance criteria. The skill follows the framework already in the repo, so this repository calls for idiomatic Playwright. A Cypress repository would call for Cypress.

**Third request.** The developer asks to run the end-to-end tests. That request belongs to `run-kane-tests`, which applies only when the user asks to run, execute, verify or check end-to-end tests, agent tests or the criteria in `tests/kane/`. For tests in the repo's own framework, it uses the repo's own runner.